An accountant who codes on the side is making an agent that tidies spreadsheet exports by running shell commands. His plan is to try it on the home computer that also stores the family photos and his only copy of a novel draft, since each conversation gets a container anyway.

He is right about the container. In the Docker Compose stack for self-hosted Claude Managed Agents, a set of workers runs every session in a sandbox container of its own, next to the server and its PostgreSQL database.

The location of those containers is what rules out his home computer. The agent's tools run in containers on the Docker host, meaning the machine where he starts the stack. For that reason the stack should go on a machine that holds nothing he needs to protect. An empty spare computer qualifies. The stack is also for development only, not production.